A database administrator hand-edited a config value last night to stop an outage, and this morning the value is back to its old setting with the problem returning. Nobody admits to changing it. Anthropic's On-Call Kit explains the pattern in its deploy-rollout triage reference: "Automation will re-apply its template over your manual fix." When deployment automation manages a config from a template, the next apply overwrites whatever was changed by hand. The reference concludes that manual mitigation buys time and only the template version is real. To confirm the cause, its first checks say to look in the deploys feed for template apply events around the time the fix vanished. The administrator should put the durable change into the template itself and treat the hand edit as lasting only until the next apply.